**Q: We review vendor models at a bank. What has Parcha said about its Claude-based tools and model governance?**

The claim comes from Parcha's CTO, Miguel Rios Berrios, in Anthropic's customer case study on the company. In his words: "Our bank-grade compliant tools are built and certified using Claude models, passing some of the most challenging model governance evaluations in the industry." The case study also lists, among Parcha's results with Claude, generalizable customer due diligence agents that pass rigorous model governance evaluations while meeting the unique needs of every customer. Parcha serves banks and fintechs, and the statement is the company's own description; the case study does not name the specific evaluations or the Claude model versions involved.